**Q: I've got a contacts spreadsheet and a wallet list to load into TRES as well. I'm assuming the transaction header skill is the wrong tool for those, right?**

Right. The `tres-upload-tx-header-validation` skill in the TRES Finance plugin for Claude Code states that it should not be triggered for either file type, and it names the replacements. For a contacts import CSV, use `tres-import-contacts` instead. For a wallet upload CSV, use `tres-wallets-upload` instead. The skill also rules out general CSV parsing that is unrelated to bulk transaction upload headers. What remains in its scope is the header row of a TRES manual transaction or sub-transaction upload CSV, meaning the exact column names that the bulk transaction upload requires.